Claude Platform's OpenTelemetry overview, found at `https://platform.claude.com/docs/en/manage-claude/opentelemetry.md`, sets the platform's two tracing forms side by side. One is called SDK tracing and the other API tracing, and the overview compares what each of them covers. Beyond that comparison, it explains the content modes and their limits, walks through example traces, and states the rules by which tokens are counted.